**Why some users keep working when the bootstrap server goes down**

A help desk technician named Omar sees an alert that the company's configuration endpoint is down, yet the accountants who opened Claude Desktop earlier that day report no trouble. He wonders whether to tell them to restart as a precaution.

A restart would end their uninterrupted access. The endpoint is a bootstrap server, which returns each user's configuration as JSON. Claude Desktop holds the full response in memory. If the server becomes unreachable while the app is running, the app keeps that in-memory response and retries, so the outage doesn't disrupt active users until they relaunch.

The full response isn't saved for the next launch, so a relaunched app has to reach the server again to get it. Files that the app writes for crash reporting can, however, hold values from the response.